A formulation scientist receives a list of computed charge and hydrophobicity values for a batch of designed miniproteins. She has no idea whether the values are ordinary or odd, because nothing sits beside them for comparison.

The comparison comes from section 2 of the Binder Gauntlet back-tests page (binder-gauntlet/backtests.md). It is the reference half of Part B, "developability profile", in the `binder-gauntlet` skill: a public panel of 24 small proteins, 16 of them marketed or clinical, with their computed descriptor ranges. The skill reports a design's own numbers against those ranges, as its Principle 4 asks.

Such a yardstick is needed because miniprotein developability has no answer key. The page cautions that falling outside a range is "a prompt to look, not a verdict".